Organization plugin delivery in third-party (3P) deployments of Claude Desktop changed in v1.32885.1 (2026-08-18). From that version, removing the organization plugins endpoint from the configuration caused the plugins it had installed to be removed from members' devices. The behavior matched what already happened when a plugin marketplace was removed.